**Getting a lead agent and its subagents running**

Once a lead agent lists its subagents, putting the team to work in Claude Managed Agents (beta) takes a session that points at the lead. The subagents are already named in the lead's `subagents.predefined_agents` (type `multiagent_20261001`, unavailable on Amazon Bedrock), and the lead decides when to delegate to them. Inline agents, which it defines on the spot and which aren't saved, are available too unless disabled. With an existing `lead_agent` and `environment`, the Python SDK call is `client.beta.sessions.create`:

```python
session = client.beta.sessions.create(
    agent=lead_agent.id,
    environment_id=environment.id,
)
```